# Questions and answers: reaching the Claude Console on Claude Models on Google Cloud (Anthropic managed)

**Where does the path to the Claude Console begin?**
It begins at the Claude page in the Google Cloud console. The first time, you get there from the **Claude Models on Google Cloud (Anthropic managed)** listing in Google Cloud Marketplace: click **Subscribe**, complete the purchase, come back to the listing, and click **Manage on Console**. Afterward, go to `https://console.cloud.google.com/agent-platform/claude-platform`, choose the project, and choose **Anthropic managed**.

**What should happen when everything is in order?**
With an active Anthropic organization, the Claude page offers an **Open Claude Console** button. Clicking it prompts Google Cloud to verify your IAM access and then send the browser to `platform.claude.com`. You arrive signed in to the new organization created for the project.

**Why does my button say "Finish Setup"?**
The Anthropic organization has been created, but its setup was left incomplete. The remedy is for an administrator to complete the organization details form.

**I followed the emailed setup link and saw "Signed in as a different account". What now?**
Click **Log out and continue**. Then use the contact email address that was entered during the Anthropic organization setup.

**A Google page says "Access blocked". Who can fix that?**
Your Google Workspace or Cloud Identity administrator can. Ask that person to allow the Claude Console in Google Workspace.

**How do these three messages differ?**
Each one calls for a different person or action. "Finish Setup" needs an administrator to finish a form, the account message needs a switch to the contact address, and "Access blocked" needs a change by the Google Workspace or Cloud Identity administrator.